The OAuth apps page in the Claude Console displays the status of each Linked billing app (beta). Four values are possible:

| Status | Meaning |
| --- | --- |
| **Testing** | You haven't published the app |
| **In review** | Anthropic is reviewing the app or a change to it |
| **Not approved** | Anthropic reviewed the app or the change and didn't approve it |
| **Active** | The app is live, and any eligible customer can link to it |